**What goes in the `{external_storage_id}` part of the delete URL? A name, a bucket, something else?**

It's a string holding the External Storage ID. For the Claude API's beta Delete External Storage endpoint, `DELETE /v1/organizations/external_storage/{external_storage_id}`, that ID normally begins with the prefix `estrg_`, as in `estrg_01SDCCSbTxrXDpWc1phhtcfK`.

There is one exception. If you go through Claude Platform on AWS and the storage has `provider_config.type` set to `aws`, its ID is the bucket's ARN and not an `estrg_` value, so the ARN is what you put in the path. Both conditions have to apply for the ARN form: access through Claude Platform on AWS, and the `aws` provider type.